An engineering program manager merges two project areas in Claude and wonders how many collaborators, shared on both the old and new surroundings, ended up with more or less access than before. Her plan was to compare two sharing lists in a spreadsheet.

The Compliance API activity feed (`GET /v1/compliance/activities`) reports both numbers on the `claude_artifact_folder_moved` activity. `member_raised_count` and `member_lowered_count` cover people with whom a folder containing the moved folder, directly or through other folders, was individually shared both before and after the move. The first counts those at a higher access level afterward, and the second counts those at a lower one.

A person's level is the highest that any of those containing folders gave them. The moved folder's own sharing is not compared. Either field is absent when it could not be determined, so her report should show a missing value as unknown and not as zero.